After a release that added several request options, a recipe assistant's calls start failing with a 400, and the team can't tell which option is responsible.

Their requests carry the `thread` field of Message Threads, the Claude Messages API beta that stores a conversation on the server (header `message-threads-2026-08-12`). The failure has `error_code` `thread_unsupported_request`, so something in the request can't be combined with a thread. A fifth `cache_control` breakpoint is one known cause, since a request with `thread` can carry at most 4.

Read `error.details.unsupported`. When present, it names the feature at fault. The team can remove that feature and keep the thread, or keep the feature and send the full conversation without `thread`. The handler also needs a default branch: any `unsupported` value that the code doesn't recognize should be treated as "send without `thread`". It should tolerate the field being absent too.